Someone who belongs to a Claude Team or Enterprise organization and wants their account taken out of it should first check their role. If they aren't an Owner, the person they need to contact is an Owner of that organization. The account and its data still exist after removal, until an Owner or Primary Owner asks Anthropic Support to delete them permanently.